**When `Mcp-Param-{Name}` headers are required for MCP events**

`Mcp-Param-{Name}` headers carry subscription arguments that a server has annotated with `x-mcp-header` in an event type's `inputSchema`. Under the MCP Events extension proposal (SEP-3415, created 2026-10-05), Streamable HTTP clients MUST support the annotation and MUST set one such header for each annotated property that has a value in `params.arguments`. The rule covers `events/poll`, `events/stream`, `events/subscribe` (each refresh included) and `events/unsubscribe`. Clients on other transports MAY ignore the annotation. Webhook deliveries are not MCP requests, so they carry no `Mcp-Param-*` headers.